**Briefing: where `/vendor-review` gets its information**

`/vendor-review` is a skill in the Operations plugin, published in Anthropic's anthropics/knowledge-work-plugins repository on GitHub. Called with a vendor name or proposal after the command, it weighs a vendor on cost, risk, performance and fit and arrives at a recommendation. Its material comes from the user and, when they are connected, from two kinds of connector.

**From the user.** The skill asks for three things. The first is who is being evaluated. The second is whether the occasion is a new vendor evaluation, a renewal decision or a comparison. The third is supporting detail: contract terms, pricing, a proposal document or current performance data. Two of the skill's tips concern this input. Uploading the proposal lets pricing, terms and service level agreements (SLAs) be extracted from the vendor's documents. For a renewal, giving current spend helps, since knowing what is paid now makes price changes easier to evaluate.

**From a knowledge base.** The skill file writes this connector as the placeholder `~~knowledge base`. With one connected, the skill searches for vendor evaluations, contracts and performance reviews that already exist, and it pulls procurement policies and approval thresholds.

**From a procurement tool.** This connector appears as `~~procurement`. With one connected, the skill pulls current contract terms, spend history and renewal dates, then compares pricing against existing vendor agreements.

The plugin's README says that its commands work standalone when the user provides context and details, so neither connector is required.